# How to Troubleshoot Zoom Phone Smart Embed

Smart Embed is one of the integration surfaces for Zoom Phone. These steps follow the phone reference in the Zoom plugin, a partner-built Claude plugin in the anthropics/knowledge-work-plugins GitHub repository.

**Step 1: Establish the surface and the auth type.** The reference's first routing question is whether the integration uses Smart Embed, the Phone REST API, webhooks, or URI launch with `zoomphonecall://` or `zoomphonesms://`. It also asks whether the app runs on Server-to-Server OAuth or user OAuth, and who the token acts as.

**Step 2: Match the symptom.** Three Smart Embed complaints are listed as common:

- A login appears but never completes.
- The widget loads, but outbound or inbound calling does not work.
- `zp-make-call` or search-and-match behaves inconsistently.

**Step 3: Compare the domain with the origin.** The approved Smart Embed domain must match the real runtime origin exactly, so confirm the two against each other.

**Step 4: Inspect the `origin` parameter.** Where a domain-level value is required, confirm that the parameter is domain-level and that its path is not mismatched.

**Step 5: Check the client and the account.** Verify the sign-in state of the Zoom client, and verify that the account meets the licensing prerequisites.

**Step 6: Tighten the messaging code.** Add strict origin handling for `postMessage`, and validate the event init sequence.

The reference gives the checks in steps 3 to 6 as a single answer pattern for all three symptoms.